**Q: Someone told me millions of Texans a year qualify for treatments and nobody ever spots them. That sounded exaggerated. Is there a real estimate behind it?**

There is. Anthropic's case study on Qualified Health and the University of Texas System gives an estimate of 4–6 million patients in Texas who qualify for evidence-based interventions each year and never get identified. The case study lists the results as preventable deaths, avoidable complications and growing strain on the healthcare system. It also states that almost every county in Texas experiences some critical physician shortage, and that the information needed to identify at-risk patients is buried in fragmented clinical data that no human could reasonably review at scale. Qualified Health's Claude-powered platform is meant to find those patients.